**Q: Is there a like-for-like agentic coding comparison of Claude Opus 5.5 and Claude Fable 5.2, with both at the same effort level?**

Anthropic's internal agentic-coding benchmark has both models at `medium`. Claude Opus 5.5, for which `medium` is the default, scored 86.6% at $0.84 USD per attempt. Claude Fable 5.2 scored 88.9% at $1.34 USD per attempt, so the extra $0.50 USD per attempt came with 2.3 more points.

Read those numbers with two details in mind. The Fable 5.2 score is from a single run. The costs are per attempt, not per solved task, so they include attempts that failed. Fable 5.2 also has data retention requirements to check before you test it yourself.